**The exemption hides one token, not both**

After a farm-supply cooperative persuaded its network team to stop decrypting one component's traffic, the developer told colleagues that the gateway could no longer see any secret from the link between their inventory server and Claude Enterprise. A colleague asked about the install step.

The colleague had a point. In an MCP tunnel behind a forward proxy that intercepts TLS, the choice called "exempt the tunnel client" hides the connect token. It leaves the setup component's requests inspected, and those requests include the setup token. A TLS-intercepting forward proxy can read any setup token, under that choice and under "inspect all connections" alike.

This matters because of what the token permits: whoever holds a setup token can add a certificate authority (CA) to the tunnel or revoke one. The cooperative should count the gateway among the parties able to read it.